Before a rewrite begins, a senior reviewer named Hassan is offered two candidates for a trial translation: the biggest file in the project and a tiny helper. He suspects that neither is right. The selection note from the first dogfood run of Anthropic's code-migration-kit-with-claude-code rejected files at both extremes. In that run, preserved in examples/run1-toml, the Python library toml 0.10.2 was migrated to TypeScript. According to selection.md, decoder.py was turned down as the stress-test file because its 1057 lines were "too large for a diff the inspector can hold". Three others, tz.py, ordered.py and __init__.py, were turned down as "too trivial to indict any rule". The file that was chosen, encoder.py, had 304 lines. Hassan can put both questions to his candidates: whether the inspector can hold the diff, and whether the file could show a rule to be at fault.